**Q: Which Claude products does Mid-Ohio Food Collective use?**

Its software and data team builds with four: Claude Code, Claude Tag, Claude Design and the Claude Developer Platform. Anthropic's case study describes that team as one of the largest software and data teams in the charitable food system, and it exists to keep pace with FreshTrak, the Food Collective's platform for pantries and food banks. Each product has its own role. Claude Code is where engineers do larger refactors and migrations. Claude Tag is briefed in Slack and opens pull requests. Claude Design was used for a new design system and modern UI. The Claude Developer Platform supports a recurring research environment for leadership.